**Troubleshooting streamed Claude API responses**

These entries follow the evaluation set of the Claude Cookbook guide on retrieval augmented generation (July 2, 2024), which describes the Claude API as it stood for Claude 3-era models. In a streamed response, content arrives in pieces called deltas.

**Symptom: several deltas in a row carry the same `index`.**
This is expected. The `index` field identifies the content block that a delta applies to, and multiple consecutive deltas can share one index. A client that opens a new block for every delta will split the content incorrectly. Apply each delta to the block that its `index` names.

**Symptom: an `overloaded_error` event appears in the stream.**
The Claude API may send this event during periods of high usage. It corresponds to HTTP status 529 in a non-streaming context. An application that makes both kinds of call should recognize the event and the status code as two forms of the same condition.

**Symptom: an interactive application feels slow to start answering.**
Measure TTFT, the time that a model takes to generate its first token. TTFT is one component of overall latency and does not describe the whole of it. It matters especially for the responsiveness of interactive applications, so record it separately from the total time of the request.